An administrator looks after a university lab where researchers hop between shared workstations. When an odd session shows up in the Claude Code telemetry, he has no way to say which computer it came from, short of asking everyone where they sat.

The environment variable `OTEL_RESOURCE_INCLUDE_HOST` solves this. Set to `1`, it makes Claude Code add the machine's name and ID to the OpenTelemetry resource attributes as `host.name` and `host.id`. Both are excluded by default.

Two conditions apply. Each workstation needs Claude Code v2.1.326 or later, and the variable must be set in the shell, user settings, or managed settings. A value in project or local settings is ignored, so adding it to the lab's shared repository settings would have no effect. In a user or managed settings file, the entry looks like this:

```json
{
  "env": {
    "OTEL_RESOURCE_INCLUDE_HOST": "1"
  }
}
```